**How do I reject bad input and validate the final answer in a Claude Agent SDK agent? I had guardrail decorators before.**

Write the guardrails as plain Python functions, one that runs before the agent loop and one that runs after it. The rejection flow then lives in your application's code rather than in a framework's.

```python
async def run_claude(msg):
    allowed, rejection = has_dollar_amount_check(msg)
    if not allowed:
        print(rejection)
        return
    async with ClaudeSDKClient(options=expense_options) as client:
        await client.query(msg)
        messages = [m async for m in client.receive_response()]
    final = messages[-1].result
    ok, override = has_decision_check(final or "")
    if not ok:
        print(override)
        return
    print(final)
```

`has_dollar_amount_check` and `has_decision_check` are your own functions, each returning a pass flag and a replacement message, and `expense_options` is your `ClaudeAgentOptions`. If you want the input check registered on the options instead, the `UserPromptSubmit` hook is the alternative.